**Briefing: why the brief-section-drafter skill may refuse to draft**

*Subject.* The conflicts gate in the brief-section-drafter skill, one of the skills in the litigation-legal plugin of Anthropic's claude-for-legal GitHub repository.

*What the skill reads.* Two files in the plugin's configuration directory come into play before any drafting:

```
~/.claude/plugins/config/claude-for-legal/litigation-legal/CLAUDE.md
~/.claude/plugins/config/claude-for-legal/litigation-legal/matters/_log.yaml
```

The first holds the case theory and house style, the latter covering citation format, structure, tone and length norms. The second is the matter log, where Claude looks for the slug that identifies the matter.

*The rule.* If the matter has no entry in `_log.yaml`, the skill instructs Claude to refuse and route the user elsewhere with this message:

> "I don't see [matter slug] in the matter log. Run `/litigation-legal:matter-intake` first so the conflicts check runs and the matter workspace is set up. I won't draft substantive work product on a matter that hasn't been intaken — the conflicts check is the gate."

The skill labels the gate unbypassable and says not to proceed on a matter that has not been through intake.

*Why intake matters.* Matter intake performs three jobs in the plugin. It runs the conflicts check, it sets up the `matter.md` and `history.md` files, and it writes the row in `_log.yaml` that the drafting skill reads. According to the skill, skipping intake produces work in an unmanaged location and bypasses the firm's conflicts discipline.

*What a user does.* Someone who receives the refusal runs `/litigation-legal:matter-intake` for the matter first, which creates the log row that the gate looks for.